Claude Code Action's contributing guide, CONTRIBUTING.md in anthropics/claude-code-action, says that a modified version of the action should be tested in a real GitHub Actions workflow. The contributor creates a test repository and makes its workflow take the action from their own branch. The `uses` line has this form, where `your-username` and `your-branch` are placeholders:

```yaml
uses: your-username/claude-code-action@your-branch
```